Claude Opus 5.5 cost less per token than Claude Opus 5 when it launched on September 22, 2026. Its price was $4 / $20 USD per MTok, where MTok means one million tokens. Claude Opus 5 stood at $5 / $25 USD per MTok, so the first figure was $1 lower and the second was $5 lower for Claude Opus 5.5 (`claude-opus-5-5`).